**Reading the full terms versus the overview**

Someone who wanted the complete wording of the Consumer Terms of Service that Anthropic made effective on April 15, 2024 needed the updated Terms of Service themselves, and Anthropic encouraged reading them from start to finish. A shorter overview also existed, limited to the key changes. That condensed version was the Claude Help Center support article titled "Terms of Service Updates."